To keep deployments when retiring an agent managed by the Anthropic Terraform provider, remove the old agent only after its deployments have moved, since destroying an agent permanently archives its deployments. The old agent's resource block therefore comes out in a second apply, run after the first has succeeded. That first apply adds the new agent's resource block, turns off the old agent's deletion protection, and repoints every deployment. Repointing means changing the deployment's `agent` argument, plus the `version` it sets, if any.